The CI README for the pull request review crew (`pr-review-crew/` in anthropics/claude-quickstarts) records one thing seen after installing the crew's GitHub Actions workflow: in a brand new repository, GitHub started no pull request runs until a workflow had run once on a push. Its advice for anyone who installs the crew and sees nothing start is to push any workflow first.